In a live-streaming shopping app, hosts demonstrate kitchen gadgets while viewers post questions in the chat. An assistant drafts replies for the host's moderator, and a draft that arrives after the chat has scrolled past is useless. The developer needs speed above all but still wants sensible answers.

Claude Haiku 5.5 is the Claude model for speed-critical applications. It offers the fastest response times while maintaining high intelligence. On the Claude API its model ID is `claude-haiku-5-5`, passed in the `model` parameter, shown here with the Python SDK:

```python
client = anthropic.Anthropic()

message = client.messages.create(
    model="claude-haiku-5-5",
    max_tokens=1024,
    output_config={"effort": "low"},
    messages=[
        {
            "role": "user",
            "content": "Answer this viewer question in 1 sentence: [question]",
        }
    ],
)
```

The request also sets effort, which is Claude Haiku 5.5's main control for speed and cost, to `low`, its cheapest and fastest level.